# Comparing the Three Pedagogy Postures in `client-letter`

The `client-letter` skill, part of the legal-clinic plugin in Anthropic's anthropics/claude-for-legal repository, helps law clinic students with routine client letters. How much of a letter Claude is told to write depends on a setting called `pedagogy_posture`. The skill's pedagogy check reads it from the supervisor guide for the practice area, found at `~/.claude/plugins/config/claude-for-legal/legal-clinic/guides/<practice-area>.md`. The setting has three values.

| Posture | Who drafts | What the skill tells Claude to do | When Claude supplies text |
|---|---|---|---|
| `assist` | Claude | Produce the letter and flag items for student review | At once; the student edits and learns by reviewing |
| `guide` (default) | The student, section by section | Produce the structure and a checklist, then give feedback | Offers to fill a section only after the student has tried once |
| `teach` | The student | Give feedback and ask leading questions when the student is stuck | One model paragraph after two attempts, only for the section the student is stuck on |

The `guide` checklist covers required elements, plain-language targets and the sign-off under the student practice rule. Its feedback addresses register, reading level, required elements and whatever the student missed. Under `teach`, Claude is also told to track what the student got right and wrong so the supervisor can see progress.

A practice area with no guide falls back to `guide`, and so does a guide that sets no posture.

One output element is common to all three postures. The skill requires this line, with the brackets filled in:

```
**Pedagogy mode: [assist/guide/teach]** — set by your supervisor's guide. This means I [description of what the student did vs what the skill did].
```